# Reading a review: why Code Review flagged some lines and skipped others

This annotated review comes from a repository that uses Code Review for Claude Code, the GitHub pull request reviewer available on Team and Enterprise plans without zero data retention enabled. The repository has this layout:

```
CLAUDE.md
REVIEW.md
api/
  CLAUDE.md
web/
```

The root `CLAUDE.md` describes where route handlers live. `api/CLAUDE.md` states a naming rule. `REVIEW.md` contains "any new API route must have an integration test" and "don't comment on generated code". The pull request touches `api/`, `web/`, and some generated files.

**A nit in `api/`.** A new handler breaks the naming rule. Newly introduced violations of a `CLAUDE.md` file are reported as nits (🟡), meaning minor issues that are worth fixing but not blocking.

**No such nit in `web/`.** A similar name there is outside the rule's scope. Code Review reads `CLAUDE.md` files at every directory level, and the rules in `api/CLAUDE.md` cover only files under `api/`.

**A docs finding.** The PR moves the route handlers, which makes the root `CLAUDE.md` statement outdated, so Code Review flags that the docs need updating.

**A missing test, and silence on generated files.** Both results come from `REVIEW.md`, which can list things to always flag and things to skip. The file can also carry company or team style guidelines and language- or framework-specific conventions that linters don't cover.